**Web fetch for a page that changes every few minutes** *Building a Go bot that has Claude summarize a live scoreboard. I was going to append random query strings to the URL to dodge cached copies. Any cleaner way?*

Use the setting on the tool itself. In the Anthropic Go SDK, the web fetch tool is declared with `WebFetchTool20260318Param`, and that struct has a `UseCache` field. Setting it to `anthropic.Bool(false)` makes web fetch bypass the cache. `Name` and `Type` can stay unset, since their zero values marshal correctly. Wrap the struct in a `ToolUnionParam` with its matching `Of*` field before adding it to `Tools:`.

```go
fetch := &anthropic.WebFetchTool20260318Param{
    UseCache: anthropic.Bool(false),
}
```